Hana, a data analyst, is joining two tables: one exported from her company's Slack records and one of workspaces pulled from the Claude API. She joined on `id` and got zero matches.

Each workspace object from Claude Tag's beta List Slack Workspaces endpoint, `GET /v1/organizations/claude_tag/slack_workspaces`, carries two different identifiers. The top-level `id` begins with `slws_` and identifies the workspace as set up in Claude Tag. Slack's own identifier is nested at `slack.workspace_id` and begins with `T`, as in `T0123ABCD`:

```json
"slack": {
  "workspace_id": "T0123ABCD"
}
```

Since her Slack records use Slack's identifiers, Hana should join on `slack.workspace_id`. The prefix is a quick check on any stray value: `T` is Slack's identifier, and `slws_` is the object's `id`.